**Signing in with Claude: a short lesson**

A new password is one more thing to ask of a person who is trying a product. When that person already has a Claude account, Signing in with Claude removes the request: they sign up for the product, and later log in to it, with the account they have.

The feature runs on Claude Platform OAuth, in which people use their Claude account to approve what a product asks for. The same service powers Linked billing, which answers a different wish: customers pay for a product's Claude usage through their own Claude organization. Both assume users who are already on Claude. A product that simply calls Claude with its own organization's credentials has neither need and requires no OAuth app.

Building sign-in starts with setting up an OAuth app, the product's registration with Anthropic, for sign-in. From there, people can arrive by two routes. They can sign up from the developer's connector, or they can sign in from the developer's product. Consider a note-taking company with both a website and a connector: the connector can bring in new sign-ups, while the website offers Claude as a way to log in. To open the app to any Claude user, the developer publishes it for review.

Claude Platform OAuth is a Beta Service, meaning prerelease software. It is provided under the developer's agreement with Anthropic, such as the Commercial Terms of Service, and under the Service Specific Terms. Endpoints, parameters, and behavior are all subject to change during the beta, and the service might not be suitable for production use.